A contractor set an API key on his laptop months ago for a side project. His new client has him configure an Anthropic profile as well. Now Claude Code shows a warning that both are set, and what he wants to know is which of the two his session is using.

The warning itself answers this from Claude Code 2.1.327 (November 17, 2026) onward. That release improved the message shown when an API key and an Anthropic profile are both set: it began saying which one is in use and how to switch to the profile.

So the contractor reads the warning and, if it names the API key, follows the steps it gives for switching to the profile. If his warning lacks those details, `claude --version` shows whether his installation predates 2.1.327.